**A new grant is the renewal mechanism for Managed Agents access tokens**

The workload authorization grant, a short-lived JWT that Anthropic sends to your token endpoint for an agent in Claude Managed Agents, covers renewal as well as first access. When an access token needs replacing, Anthropic signs another grant. An authorization server therefore shouldn't issue a refresh token. It should always report the token's lifetime in `expires_in`, which lets Anthropic renew before the token expires. The feature is in beta and available by request.